Whether a security check should run on request or automatically decides which Claude Code option fits. To check code at a moment of their own choosing, developers type `/security-review` in a Claude Code session. To have pull requests examined without anyone starting the check, a team sets up the security review through GitHub Actions. These are the two ways of using automated security reviews in Claude Code.